An open-source maintainer opened a pull request proposing a Model Context Protocol (MCP) change before the project's six-month release cycle took effect. It has a long comment thread, and she is about to close it and file a fresh copy under the new process. That isn't necessary.

The MCP roadmap updated 2026-11-16 states that Specification Enhancement Proposal (SEP) pull requests opened before the release cycle took effect remain valid. Her SEP keeps its number, its discussion and any completed decisions. Two things are required before its next formal review: sponsorship from a working group or from the Core Maintainer group, and an entry in the SEP review queue. She should leave the pull request open, seek a sponsor from one of those groups, and make sure the proposal is entered in the queue.